**Why is my latest dev box still the connection in Claude Desktop?**

*I clicked Create Dev box last week, I'm finished with that machine, and I archived its sessions. I'd like Desktop to let go of it. What am I missing?*

**Create Dev box** comes from an `sshHostCommands` entry, a setting that runs a command to build a remote machine. Claude Desktop holds on to the most recent machine an entry created as that entry's SSH connection. You have two ways out: create another machine, or remove the `sshHostCommands` entry. If an administrator deployed the entry, ask that person to take it out. After that, delete any leftover SSH connection to the old machine, then quit and reopen Desktop.